A pull request at a boat-charter marketplace adds a literal line, `upstream.tls.include_system_cas: true`, at the bottom of `config/mcp-proxy.yaml`, although the file already has an `upstream` block. The author wants the proxy of a Claude Enterprise MCP tunnel to connect to the company's login server.

The dotted name is shorthand for nested keys, and it belongs inside the `upstream` key that already exists:

```yaml
upstream:
  tls:
    include_system_cas: true
```

These proxy settings aren't per route. All routes share them, so the author keeps whatever the booking and weather MCP servers already need and adds the new value alongside. On Docker Compose the edit goes in `config/mcp-proxy.yaml`. In a deployment that uses chart values, the same nesting goes under `gateway.config`.